**`workflow_run.status_ended` came in ten minutes ago and the chat is silent. Keep waiting or poke it?**

That depends on the session's state. In Claude Managed Agents (beta), the agent gets a turn to read the outcome after a workflow run (a program it started in the background) ends. Two conditions delay the turn: the session is at its budget, or the primary thread is waiting on your client. With async tools, the agent can read how a run ended even while a call waits on your client.

If you interrupted the session, waiting may not help, since the turn might never come. Send a `user.message`, or read `result` on the `workflow_run.status_ended` event yourself. After an archive or termination there is no turn.